**Since enabling status notes, I see gaps in our streaming traces just ahead of each note. Did I misconfigure something?**

A gap there doesn't point to a configuration error. When you stream a Messages API response, a pause of several seconds before a progress update is normal. A progress update is the short note that a supported model, such as Claude Opus 5.6, writes between tool calls, and it arrives as its own thinking block right before the call that it introduces.

If the notes are showing up with text, the beta setup is working: `thinking.display` is `"updates"` and the `thinking-display-updates-2026-08-18` beta is being sent. Expect those few quiet seconds in your traces, and allow for them in any alert that watches for silence in the stream.